**Timeline of an interactive camera overlay in a Zoom App**

This sequence draws on the Zoom plugin's guide to camera mode, the Zoom Apps SDK Layers API feature that overlays content on a user's camera video.

**Configuration.** The app imports `zoomSdk` from `@zoom/appssdk` and calls `zoomSdk.config()` with `version: '0.16'`. The quick start declares twelve capabilities: `getRunningContext`; `runRenderingContext` and `closeRenderingContext`; `drawParticipant` and `clearParticipant`; `drawImage` and `clearImage`; `drawWebView` and `clearWebView`; `postMessage` and `onMessage`; and `onRenderedAppOpened`.

**First draw.** Camera mode uses CEF (Chromium Embedded Framework), which initializes with a delay. The guide's remedy is a helper that it defines, `drawWithRetry(drawFn, maxRetries = 5)`. It runs the drawing function, waits `200 * Math.pow(2, i)` milliseconds after failed attempt `i` (200 ms, 400 ms, 800 ms and onward), and rethrows the error when the last attempt fails too.

**Overlay on screen.** A call to `zoomSdk.drawWebView` renders the app's home URL off-screen and places it on the camera frame, an approach that the guide recommends for interactive overlays driven from the sidebar app. The webview may span the full frame. With `rtHeight` as the frame height, setting `y: rtHeight * 0.67` and `height: rtHeight * 0.33` confines it to the bottom third.

**Live updates.** The sidebar instance issues a command such as `zoomSdk.postMessage({ command: 'show-nametag', name: 'John' })`. The camera mode instance picks it up through `zoomSdk.addEventListener('onMessage', ...)`, with no `connect()` call needed.

**Hiding.** Calling `zoomSdk.clearWebView()` hides the overlay without stopping the app.